`x-api-key` is the header that authenticates a cURL request to Claude Managed Agents (beta `managed-agents-2026-04-01`). Its value is the API key, typically exported first as the `ANTHROPIC_API_KEY` environment variable. Request bodies are JSON and are labeled with `Content-Type: application/json`. No SDK has to be involved.

```bash
export ANTHROPIC_API_KEY="your-api-key"

curl -X POST https://api.anthropic.com/v1/environments \
  -H "Content-Type: application/json" \
  -H "x-api-key: $ANTHROPIC_API_KEY" \
  -H "anthropic-version: 2026-10-21" \
  -H "anthropic-beta: managed-agents-2026-04-01" \
  -d '{
    "name": "my-dev-env",
    "config": {
      "type": "cloud",
      "networking": { "type": "limited", "allow_package_managers": true, "allow_mcp_servers": true }
    }
  }'
```